An MCP extension can iterate faster when its releases do not have to move in step with the core Model Context Protocol. Nothing forces that coupling, because extensions are additions to the specification that implementations may choose not to adopt. Separate versioning, one of the design choices in SEP-2133 (Extensions, created on 2025-01-21), follows from those two points. The proposal recommends that extensions carry versions while leaving the scheme unspecified. Changes made to the protocol after SEP-2133 became Final are tracked in the current specification and its changelog.